The Claude API SDKs support error handling at four levels of specificity. Code can catch one error code, such as `enforced_spend_limit_reached`; one HTTP status, such as a 429; a connection failure, meaning an error with no response; or every other error response through a general branch. A single handler can combine all four levels, ordered from narrow to broad. These patterns need the latest version of the SDK.